**Q: I need to pull two thousand records every night. Zapier would be pricey at that scale, so Claude should just code straight against the app's API instead, right?**

No. The Zapier reference in the build-connector skill of Anthropic's Small Business plugin uses a nightly pull of two thousand records as its example of volume that makes Zapier's per-task billing absurd. In that situation it tells Claude to stop and say so plainly rather than present a bad Zapier bill as the only option. It also says high volume is still not a reason to hand-build against the app's raw API. At that volume, a scheduled export is usually the right answer, according to the reference.